# Questions and Answers on the Beta Google-Managed Data Controls API

**What do the Data Controls endpoints manage?**
They manage a user profile's encryption keys and storage buckets for Claude on Google Cloud's Agent Platform. The endpoints belong to the beta Claude API and work through two controls.

**What are the two controls called?**
One is `cmek`, short for customer-managed encryption key. The other is `storage`, which covers customer-owned storage.

**Which forms can the key control take?**
`BetaGoogleManagedCMEKControl` has two: `BetaGoogleManagedCMEKDisabled` and `BetaGoogleManagedCMEKEnabled`. The `type` field shows which one an object is.

**Is the same type used to set the key control?**
No. Setting `cmek` uses `BetaGoogleManagedCMEKControlParams`, which is either `BetaGoogleManagedCMEKDisabledParams` or `BetaGoogleManagedCMEKEnabledParams`, again discriminated by `type`.

**Can a key be made unusable as soon as a region retires it?**
It should not be. A retired key is described by `BetaGoogleManagedRetiredKey`, and the customer must keep that key usable until its `expires_at` time.

**How does the API refer to a Cloud Storage bucket?**
It uses `BetaGoogleManagedBucketReference`, which names a bucket by its own name and by the project that holds it. The field `bucket_name` carries the bucket's Cloud Storage name. The field `project_number` carries the number of the Google Cloud project that holds the bucket.

**Is `project_number` sent as an integer?**
It is a string, like `bucket_name`, and it contains the project number in decimal. A placeholder value would be written `"123456789012"`, with the quotation marks.